**`betas` on `anthropic_beta_tunnel_certificate`**

`betas` is the optional argument of `anthropic_beta_tunnel_certificate`, the Anthropic Terraform provider's resource for a CA certificate attached to a tunnel. Its type is List of String, and its entries are values to send in the `anthropic-beta` header. They are sent in addition to two other things: `mcp-tunnels-2026-06-22`, which is always sent, and the values in the provider's own `betas`.